`computer_20251124` works for computer use with Claude Haiku 5.5 on Amazon Bedrock, where it serves as an alternative to the standard migration target. That standard target is the `computer_toolset_20260801` toolset. Messages API code that currently uses `computer_20250124` with an earlier Haiku model should replace it with the toolset, or, on Amazon Bedrock, with either of the two options.